**Our staff chat with Claude through claude.ai seats, and a few have personal Max subscriptions. Will Access Transparency log it when Anthropic views those conversations?**

It won't for either group. Access Transparency records human access by Anthropic personnel as `anthropic_access` events in the Compliance API Activity Feed, but only for covered surfaces. Claude for Enterprise (claude.ai seats) is not one of them, and neither is Claude for Work. The consumer plans are ineligible altogether: Claude Free, Pro, Max, and Ultra. Covered surfaces include the Claude API at `api.anthropic.com` and Claude Code when it's used with an API key.